**Smart reports and Smart Reports MCP (beta) permissions**

Smart reports and Smart Reports MCP (beta) fall under usage analytics on Claude Enterprise plans and have two separate permissions. Only Owners and the Primary Owner can turn them on or off. When they are turned on, Admins, Owners and the Primary Owner can use them. Users can neither use them nor switch them on or off.